"Rate limiting" is the third limitation that the Zoom plugin's RTMS AI integration guide gives for free models on OpenRouter, which it names as Gemma, Qwen and DeepSeek. The guide says an integration using them may get 429 errors. Its suggested solution is to implement retry with backoff and to stagger requests. The Zoom plugin is a partner-built Claude plugin in the anthropics/knowledge-work-plugins repository.